Some workloads consist of a lot of output and a few planning decisions that deserve a smarter model. The Claude API can split such a job: a quick, cheaper model such as `claude-sonnet-5` produces most of the tokens and, mid-generation, consults a more intelligent model such as `claude-opus-5-5` for strategic guidance. The first model is called the executor and the second the advisor. The feature that connects them is the advisor tool, which is server-side and in beta. It accepts only valid pairs, in which the advisor is no less capable than the executor.